**Q: Does an assistant that searches Zoom meetings through MCP still need OAuth set up first? My guess is yes.**

Yes. The "APIs vs MCP Routing" guide in the partner-built Zoom plugin for Claude, part of Anthropic's `knowledge-work-plugins` repository, calls this setup Pattern B, MCP-first AI tool workflows. It has two steps, each handled by a skill in the plugin:

1. `zoom-oauth` supplies the user OAuth token that the MCP server requires.
2. `zoom-mcp` handles semantic meeting search, summaries, recordings/transcripts, and tool invocation.

The credential named in this pattern is specifically a user OAuth token, and obtaining it comes before any use of the Zoom MCP server.